**Our little BigCommerce store has never run any automations, and I'd like to follow up on abandoned carts. A friend said the Automations.app plugin for Claude helps plan that sort of thing and also measures whether it made money. Did she get that right?**

She did. The plugin's full name is BigCommerce Sales & CRO - Automations.app, and its Claude marketplace listing says you can use it to plan three kinds of automations: welcome, abandoned cart, and win-back. The listing also says it can be used to measure incremental orders and profit, so the measurement covers profit as well as the number of additional orders. As you review what it suggests, note the listing's disclosure that results may recommend Poptin's own BigCommerce app or free signup, or mention paid plans.